**Q: My renderer assumes everything meant for the user comes back in `text` blocks. Does that hold for status updates from an Opus 5.6 coding agent?**

It holds only in part. Claude Opus 5.6 delivers its plan and most short updates as `text` blocks, so your renderer catches those. Updates longer than a sentence or two arrive in a different block type: progress-update `thinking` blocks. Those blocks are empty by default, which leaves nothing to display even if your code reads them.

To fill them, send `thinking: {"type": "adaptive", "display": "updates"}` with the `thinking-display-updates-2026-08-18` beta. Each progress-update block then carries a summary of its update, and the model's reasoning stays hidden. Render the `text` blocks along with each `thinking` block that has text.